To avoid repeating research, one HubSpot team using Claude Cowork lets every person and every agent draw on a single shared store of customer insights, decisions, data analysis, RFCs and key Slack threads. For heavy lifting, the recommendation is to run agents in parallel, on the grounds that doing so saves time and keeps one's own context window clean. Both practices were described by Staff Product Manager Sejal Parikh, who calls the shared store a team-level context repository.